Three developers at a catering company each handle failures differently in the MCP server that gives Claude its ordering tools. One returns a dictionary, one raises a built-in Python error, and one uses the SDK's own error class. Nkechi, their lead, wants a single convention.

For version 2 of the MCP Python SDK, the convention to pick is `raise ToolError("...")`. A failed tool result needs the error message sent to Claude and the result's `isError` field set to true, which marks it as a failure. The three styles compare as follows:

| Code in the tool | Error message sent? | `isError` set to true? |
|---|---|---|
| `raise ToolError("...")` | Yes | Yes |
| `return {"error": "..."}` | Yes | No |
| `raise ValueError("...")` | No | Yes |

Only `ToolError` does both. Nkechi has the team import it with `from mcp.server.mcpserver.exceptions import ToolError` and raise it for each problem a tool can run into.